**What the project file provides and what Program.cs provides in a Claude C# app**

A console program that uses the Anthropic C# SDK splits its setup between two files. Knowing which file is responsible for which job prevents a few avoidable build failures.

The `.csproj` describes the project. In the standard quickstart, `dotnet new console` creates it and `dotnet add package Anthropic` adds the SDK reference. The console template also turns on `<ImplicitUsings>enable</ImplicitUsings>`, a setting that SDK sample code takes for granted. When a project has no such line, the code must import whichever of `System.Linq`, `System.Collections.Generic`, `System.Threading.Tasks` and `System.IO` it relies on.

`Program.cs` holds the developer's code: `using` lines followed by top-level statements, meaning statements written directly at file level. `dotnet run` executes it. This complete file compiles as written:

```csharp
using System;
using Anthropic;
using Anthropic.Models.Messages;

AnthropicClient client = new();

var message = await client.Messages.Create(new MessageCreateParams
{
    Model = "claude-opus-5-6",
    MaxTokens = 1024,
    Messages = [ new UserMessageParam { Content = "Hello, Claude" } ],
});

Console.WriteLine(message);
```

Three imports, one client, one request and one print statement make up the whole program. The request to `claude-opus-5-6` is awaited at file level, and the message that comes back is handed to `Console.WriteLine` in one piece. A call to `client.Beta.Messages.Create(...)` is awaited and printed in the same way.

Nothing in the file names the package, because the `.csproj` already does. .NET has a separate syntax for file-based apps that uses `#!/usr/bin/env dotnet` and `#:package Anthropic@*`. Those lines are wrong in a file built through an existing `.csproj`, where they produce `CS1024: Preprocessor directive expected`.